No fetching, no searching and the `auto` permission policy: this combination fits a Claude Managed Agents code reviewer whose job does not need the web. The policy lets a call pause until you approve it, and `allow` should never be the answer to every pause. A single `agent_toolset_20260401` entry, the built-in toolset, expresses all of it in Python:

```python
agent = client.beta.agents.create(
    name="Code Reviewer",
    model="claude-opus-5-6",
    tools=[
        {
            "type": "agent_toolset_20260401",
            "default_config": {"permission_policy": {"type": "auto"}},
            "configs": [
                {"name": "web_fetch", "enabled": False},
                {"name": "web_search", "enabled": False},
            ],
        },
    ],
)
```